# Design note: a shared Bash status line for Claude Code

**Goal.** One Bash script should drive the Claude Code status line, the bottom bar that displays a script's output, for a mixed team. Some members subscribe to claude.ai Max, and others work behind a Claude apps gateway with spend limits. The script has read its JSON from stdin into `input`, and `MODEL`, `REMOTE` and `REPO_NAME` hold the model name, HTTPS repository URL and repository name.

**Choice 1: optional fields use `// empty`.** The `rate_limits` object exists only for claude.ai Pro, Max, and Ultra subscribers or behind such a gateway, and only after the first API response. With `// empty`, `jq` outputs nothing for a missing value, so `[ -n "$FIVE_H" ]` decides whether the segment is added.

**Choice 2: spend prefers dollars.** Gateway users get `rate_limits.spend_limit`, with fields that include `used_usd`, `limit_usd` and `used_percentage`. Because the dollar fields can be absent, the script shows `spend: $314.12 / $500` when `used_usd` exists and `spend: 63%` when it does not.

**Choice 3: the link uses `printf '%b'`.** The repository name is made clickable with OSC 8 escape codes, which are written with backslashes. Across different shells, `printf '%b'` handles such escapes more dependably than `echo -e`.

```bash
FIVE_H=$(echo "$input" | jq -r '.rate_limits.five_hour.used_percentage // empty')
LIMITS=""
[ -n "$FIVE_H" ] && LIMITS="5h: $(printf '%.0f' "$FIVE_H")%"

SPEND_PCT=$(echo "$input" | jq -r '.rate_limits.spend_limit.used_percentage // empty')
SPEND_USD=$(echo "$input" | jq -r '.rate_limits.spend_limit | select(.used_usd != null) | "$\(.used_usd) / $\(.limit_usd)"')
[ -n "$SPEND_PCT" ] && LIMITS="${LIMITS:+$LIMITS }spend: ${SPEND_USD:-$(printf '%.0f' "$SPEND_PCT")%}"

if [ -n "$REMOTE" ]; then
    printf '%b' "[$MODEL] 🔗 \e]8;;${REMOTE}\a${REPO_NAME}\e]8;;\a\n"
else
    echo "[$MODEL]"
fi
[ -n "$LIMITS" ] && echo "$LIMITS"
```

Each print statement creates its own row, so usage appears beneath the link.